During an incident, whoever is triaging needs to reach the affected service's repository and begin investigating quickly. A runbook step can reduce that to a single click that starts Claude Code in the correct repository with a diagnostic prompt prepared in advance. The tool for this is a deep link using the `claude-cli://` scheme. Before adding one, check that the system displaying the runbook permits custom URL schemes, because some Markdown renderers accept only `http` and `https` links.